**Q: Some of our laptops still run an older Claude Desktop 3P build, and they seem to ignore `allowedEgressHosts` in the built-in browser. What's going on?**

Check whether those devices run a version before Claude Desktop 19.28495.0. The key that lists your allowed egress hosts had an earlier name, `coworkEgressAllowedHosts`. An earlier version of Claude Desktop ignores the newer name, `allowedEgressHosts`, and then doesn't limit the built-in browser to your hosts.

Use `coworkEgressAllowedHosts` in two situations: for devices on a version before Claude Desktop 19.28495.0, and on a Claude apps gateway. In both cases, put your list of hosts under the earlier name.